Per-wallet balance snapshots in Tres Finance get updated even when a user chooses the faster collection option that leaves transactions out. Transaction ingestion is the single part omitted, so stored data does change. A user who expects this option to write nothing is mistaken, a point made by the TRES Finance plugin's `tres-data-collection-commit` skill for Claude Code. The option is the balances-only mode of a commit, the job that pulls on-chain data for onboarded wallets, and it corresponds to `balancesOnly` being `true` in `triggerCommit`.